**Hiding a plugin from one group may not hide it from everyone in it**

Say the Support group holds `not_available` for an organization-owned Claude Enterprise plugin and the Engineering group holds `auto_install`. A member of both has the plugin installed, because the most permissive group value wins in the order `required`, `auto_install`, `available`, `not_available`. The organization-wide value plays no part for this person; it applies only to members outside every group that holds a setting. Each role-based access control group can hold one such value per plugin, which the Plugins API calls an installation setting.